Only one of the three active work items of the MCP Tasks and Events Working Group carries the status Final. It is championed by Peter Alexander (GitHub handle @poita), a lead of this Model Context Protocol group, whose mission includes defining how servers proactively notify clients of state changes. The item in question is the Events Extension, numbered SEP-3415, which the group names as its Events specification.